Claude Science setup, the process of adding Claude's research plugins to an account, can be opened in two ways. The first is to go to claude.ai/science and turn on Claude Science. The second happens in a chat: Claude may offer to set it up when a question suits Claude Science or when the user asks for it. A user who selected **Not now** on an earlier occasion sets it up from claude.ai/science.